**Relabeling a released Claude plugin**

An author who wants a released Claude plugin to carry a different label should edit `displayName` in the manifest, `.claude-plugin/plugin.json`. For example, `"displayName": "Expense Reports"` can be reworded when a new label is wanted. The identifier that people use to install the plugin and refer to it has to stay the same once the plugin is out, which is a reason to choose a product-specific value before release. That fixed identifier is the manifest's `name` field, such as `"expense-reports"`.